An agent's own instructions can be mistaken for an attack. On the Claude API, certain models regard text that the application's agent code places within a tool result, or immediately following it, as a possible prompt injection. That matters whenever the code shows the model a count to pace itself by, such as the time elapsed, a warning that the next call is the last, or a task budget. These visible counts are called signals, and each needs a check against the specific target model before it goes in.